**Q: Claude Code's tool calls crowd my VS Code chat, and I hate reaching for the mouse when a permission prompt appears. Any commands for these?**

The Claude Code VS Code extension has one for each.

**Toggle Focus View** (extension v2.1.221 or later) hides or shows tool activity in the conversation. Press `Ctrl+Option+F` on Mac or `Ctrl+Alt+F` on Windows and Linux. The shortcut requires a visible chat panel.

**Focus Last Message** (extension v2.1.268 or later) moves keyboard focus to the chat panel's newest message or to a waiting permission prompt. It has no keyboard shortcut listed.